Text searches produced a list of 23 lines to change in a tenant-maintenance triage tool before its Claude client moves from a 0.x release to 1.x. The developer distrusts the number, since a search finds only the strings he thought to type.

A type checker gives him an independent second list. Once version 1.x of the `anthropic` Python SDK is installed, `pyright` or `mypy` flags nearly all of the edits the upgrade requires. The order matters: the checker has to see 1.x, not the old release.

He installs 1.x, runs the checker, and compares its output with his inventory. An upgrade-related error missing from his list is a call site he overlooked. "Nearly all" is not all, so the searches stay: mocking and tracing code that patches `httpx`, for example, silently stops seeing SDK traffic.